Logging what was just created in Claude Managed Agents needs no extra request in Go, since the create calls return the values. For an agent from `client.Beta.Agents.New`, the identifier to store for later sessions is `agent.ID` and the version number is `agent.Version`. For a session from `client.Beta.Sessions.New`, the identifier is `session.ID` and the status is `session.Status`.

```go
session, err := client.Beta.Sessions.New(ctx, params)
if err != nil {
    panic(err)
}
fmt.Printf("agent=%s v%d session=%s status=%s\n",
    agent.ID, agent.Version, session.ID, session.Status)
```